**"This computer only allows certain Claude Console organizations."**

This message opening appears in Claude Desktop 5.11492.0 or later when a user selects a Claude Console organization that the administrator hasn't listed in `forceLoginOrgUUID`. The same policy explains two other symptoms: sessions in the Claude and Code tabs that won't start on a saved sign-in belonging to an unlisted organization, and sessions that won't start because the renewal of a saved sign-in with Anthropic, done at each launch, failed. All three come from `enforceConsoleSignInOrgList` being enforced in the managed profile.